**For an internal cheat sheet, I want every request header that Anthropic documents for raw HTTP calls to the Claude API. How long is the list?**

It has five entries for cURL and raw HTTP use:

| Header | Value | Role |
| --- | --- | --- |
| `Content-Type` | `application/json` | Required |
| `x-api-key` | Your API key | Authentication |
| `anthropic-version` | `2026-10-21` | Required, gives the API version |
| `anthropic-beta` | Beta feature IDs | Required for beta features |
| `anthropic-workspace-id` | `wrkspc_...` | Required for a key scoped to the whole organization |

Mark the last two as conditional on your sheet. `anthropic-beta` depends on whether the request uses a beta feature, and `anthropic-workspace-id` depends on the scope of the key. Add a warning beside the workspace header as well: Admin API requests refuse it, so it stays off those calls.